While containerizing an event-logistics agent adapted from Anthropic's Python orchestration mode example (a session-level switch that fans work out to parallel subagents on the Claude API), a developer lists every environment variable the file reads and is unsure what value one of them needs.

```python
DOC_TEST_MODE = bool(os.environ.get("DOC_TEST_MODE"))
MAX_TOTAL_SUBTASKS = 2 if DOC_TEST_MODE else 200
MAX_SUBAGENT_TURNS = 1 if DOC_TEST_MODE else 15
MAX_MAIN_TURNS = 1 if DOC_TEST_MODE else 30
```

`DOC_TEST_MODE` needs no value at all. It exists so that an automated docs harness can confirm the file compiles and finishes quickly without running the full orchestration. When it is set, both loops are capped at one turn and subtasks at 2. For real runs it stays unset, so the developer leaves it out of the container and gets 200 subtasks, 15 subagent turns and 30 main turns.